Grace, a developer at an engineering consultancy, wants to look at the revisions of her agent's saved notes. Her first guess puts a versions suffix after the identifier of an individual note.

The Claude API beta reference arranges it differently. The notes are memories, their container is a memory store, and memory versions have paths directly under the store, not under an individual memory:

```
GET /anthropic/v1/memory_stores/{memory_store_id}/memory_versions
GET /anthropic/v1/memory_stores/{memory_store_id}/memory_versions/{memory_version_id}
```

The first request is List Memory Versions, and its path needs only `memory_store_id`. The second is Retrieve a Memory Version, which adds `memory_version_id` to pick out one version. Neither path contains `memory_id`. Grace drops her guessed address and builds both URLs from the store's identifier and the `memory_versions` segment.